A nightly job at a small logistics company runs `claude -p`, Claude Code's non-interactive mode, to summarize failed deliveries. One morning the report was missing: the config file `~/.claude.json` on the build machine had been damaged, and Claude Code had exited. The operations engineer started drafting a wrapper script to copy a spare file into place before every run.

An environment variable makes that wrapper unnecessary. Claude Code 2.1.348 (December 15, 2026) added `CLAUDE_CODE_RESTORE_CONFIG_FROM_BACKUP`. With it set, `claude -p` restores a damaged `~/.claude.json` from its newest good backup instead of exiting.

She sets `CLAUDE_CODE_RESTORE_CONFIG_FROM_BACKUP` in the job's environment and leaves the `claude -p` command as it is. The recovery depends on the variable being set, and it draws on the most recent backup that is still good.